**Did someone with no programming experience really win the Claude Code Global hackathon? I heard it was a lawyer.**

Yes, according to the description of a Code with Claude session on claude.com. It says the winner of the Claude Code Global hackathon was a personal injury lawyer with "zero coding background." The work continued after the competition: the same description says the lawyer then took CrossBeam, an AI system for reviewing permits, to production city pilots. So the account has two stages, first the hackathon win and then the city pilots of CrossBeam, both credited to a person whose profession was personal injury law and who had no background in coding.